**Where do I control individual Microsoft 365 tools in Claude? I want some turned off and some gated.**

Go to your connectors at claude.ai/customize/connectors/yours, select **Microsoft 365**, and find **Tool permissions**. You set each tool there:

* **Needs approval** is the choice for tools that make changes when you want to approve them yourself.
* **Blocked** turns a tool off.
* **Always allow**, where you can choose it, lets Claude use the tool without asking until you select **Needs approval** again.

Check the message box's **Permission mode** as well, if it has one, because in **Auto** Claude can use a **Needs approval** tool without asking unless an automated check flags the action as risky. On Team and Enterprise plans, an Owner or Primary Owner can limit these choices.